One user profile per end customer gives Anthropic a smaller target for safety enforcement on Claude Platform. An end customer is a person or company that uses Claude through your product, and the user profile identifies that customer's Claude API requests. A restriction or a ban can then land on the single profile instead of on your entire organization. In that case, requests from your remaining end customers carry on unaffected.